Siobhan is writing a client that connects to servers over HTTP. In testing, one server offers twelve tools, and one of them asks for a parameter to be copied into a header with an empty name. Her code throws an error and the user loses all twelve.

The Model Context Protocol (MCP), specification version 2026-07-28, defines a narrower response. A client on the Streamable HTTP transport MUST reject a tool definition when any of its `x-mcp-header` values (the annotation that mirrors a parameter into an HTTP header) breaks the constraints. Rejecting means leaving that tool out of the `tools/list` result. The client SHOULD also log a warning with the tool's name and the reason. Siobhan's user keeps the eleven valid tools.

If she later adds another transport such as stdio, the client MAY ignore `x-mcp-header` annotations there altogether.